Only the sign of a value survives when Voyage AI reduces an embedding to single bits. A tiny positive number like 0.00030612946 turns into 1, whereas anything at or below zero turns into 0. The sequence -0.03955078, 0.006214142, -0.07446289, -0.039001465, 0.0046463013, 0.00030612946, -0.08496094, 0.03994751 thus yields the byte 01001101, whose leftmost bit is the most significant. This is binary quantization, set with `output_dtype` on supported models. The byte is the unsigned 77 with `ubinary` and the signed -51 (77 - 128, offset binary) with `binary`.